A wedding planner finds a tool in Claude's public gallery that suits her business. She'd like to copy it and link it to her accounts, and she wonders what comes with the copy and whether the tool has been vetted.

For Claude's public Explore page, Anthropic states three things. The original artifact, meaning the thing its creator made by describing it to Claude, still belongs to the person who made it. Copies from the public page don't include saved data, so the version she gets through "Make your own" arrives without it. Company Explore pages differ here, since a coworker's version there may include the original's files and any saved data that coworker can see.

On vetting, Anthropic says it hasn't verified everything these artifacts do. The planner should check what the artifact can access before she connects her accounts.